**Research in the Claude apps: how it works**

On April 15, 2025, Anthropic published "Claude takes research to new places," a post announcing two additions to the Claude apps. The first was Research. The second was a Google Workspace integration that connects a user's email, calendar and documents to Claude. Anthropic tied both to a vision it had set out earlier that year, in which Claude is a collaborative partner that delivers hours of work in minutes. Its stated approach to that vision was to widen the context Claude can reach and the kinds of outputs a user can generate with it.

Research draws on two bodies of information. One is the user's internal work context, such as the contents of a connected Google Workspace account, and the other is the web. Claude can search across both, which Anthropic said helps people make decisions and act faster than before.

Anthropic describes the feature as operating agentically, which here means that Claude directs the course of the inquiry itself. It runs several searches that build on one another and decides what to investigate next. It also looks at different angles of the question automatically and works through the open questions in a systematic way.

The output is a thorough answer with citations that are easy to check, so that the reader can trust the findings. According to Anthropic, Research returns high-quality, comprehensive answers in minutes, which makes it practical for the several research tasks a person takes on during a workday. The company singled out this balance of speed and quality as what sets Research apart.